**Q: My wrapper script stops a Claude Code self-hosted runner with `kill -- -<pid>`. That signals everything the runner spawned, doesn't it?**

Only part of it. The `post-session` lifecycle hook and the Claude session child each run in their own POSIX process group, separate from the runner's. A process-group-wide signal therefore misses a `post-session` hook that's mid-run and misses the session child. The same holds for shell job control and group-wide watchdogs.

Such a signal does reach the runner itself, along with a subprocess in the middle of a `checkout` hook, which deliberately stays attached to the runner's group. The isolation covers process-group signals only: cgroup-wide kills, such as systemd's default `KillMode=control-group`, reach everything, the hook included. Self-hosted environments are in public beta on Team and Enterprise plans.